Error handling that watches for just one status code can miss a data retention failure on Claude Opus 5.6 (`claude-opus-5-6`). A 400 is what the Claude API sends when the model's 30-day retention requirement isn't met. A 403 is the counterpart on Claude Models on Google Cloud (Google managed), and it continues for as long as one setting stays off, unless the project has approval to run the model with zero data retention (ZDR). The setting that clears the 403 is data sharing.